Given `vision-example.jpg` in the working directory, a Python script can turn it into a reusable reference for Claude. The script opens the file in `"rb"` mode, uploads it with the Anthropic SDK, and places the returned ID in an image block for `claude-opus-5-6`:

```python
import anthropic

client = anthropic.Anthropic()

with open("vision-example.jpg", "rb") as f:
    file_upload = client.files.upload(file=("vision-example.jpg", f, "image/jpeg"))

image_block = {"type": "image", "source": {"type": "file", "file_id": file_upload.id}}

message = client.messages.create(
    model="claude-opus-5-6",
    max_tokens=1024,
    messages=[{"role": "user", "content": [image_block, {"type": "text", "text": "Describe this image."}]}],
)
print(message.content)
```

Base64-only platforms, namely Claude Models on Google Cloud (Google managed) and Amazon Bedrock, lack this route, which is the Files API image source.